**Organization settings from the standalone Claude Science app**

Organization settings configured in the standalone Claude Science app mostly don't carry over automatically to Claude Science (beta) in Claude. Modal settings, NVIDIA BioNeMo NIM settings, and custom connector settings are among those that don't come over. When an admin sets up Claude Science in Claude, four areas deserve a review: plugins, connectors, network access, and memory.